The trace file path is part of every piece of evidence given by the analyzer, the subagent that proposes changes while hill-climbing a Claude-powered app on an eval. Each citation pairs a verbatim quote of the relevant lines with this path:

```
<vN>/traces/<case_id>_rep<k>.json
```

Here `<vN>` is the round's variant and `<k>` is the rep, or repeated run. If the full viewer built `report.html`, the citation also carries a deep link that opens the same rep:

```
report.html#tab=transcript&ex=<case_id>&cmp=<vN>&rrep=<k>
```